Whether an outbound request from an @Claude session is allowed or denied depends on the first rule that matches it. When more than one policy bundle covers the session, there is still only one ordered list to check, because the allow/deny entries of all those bundles are combined into it. The `config-guide` skill of `claude-tag-troubleshoot`, in the `anthropics/claude-tag-plugins` repository on GitHub, describes this as the way that rules from several identity profiles are merged.